Two colleagues disagree about switching models in Claude Code. Hana says a switch lasts only for the current session; Ruben says his choice carried over to the next one. Each is describing a different version.

In version 2.1.144 (May 19, 2026), `/model` changed the model for the current session only, and pressing `d` in the model picker set a default for new sessions. That is Hana's experience.

Version 2.1.153 (May 28, 2026) reversed the arrangement. Picking a model with `/model` saved it as the default for new sessions, matching the IDE, and `s` in the picker switched models for the current session only. The `d` action was replaced by `s`, and anyone who had customized the `modelPicker:setAsDefault` keybinding needed to rename it to `modelPicker:thisSessionOnly` in keybindings.json.

Running `claude --version` tells each of them which version they have.